**Design note: how collaboration works on a Claude artifact**

Claude artifacts are built around one shared page. An artifact is a document, slide deck, design, spreadsheet, whiteboard, dashboard or animation that Claude makes and keeps open beside a conversation. Because it has its own page and link as well, a team can work on it directly in Claude.

*One page for everyone.* Claude hosts the page, and every person the artifact is shared with opens that same page.

*The chat stays with the creator.* Collaborators see the artifact and its comments. The creator's conversation with Claude, including any brainstorming that led to the artifact, is not visible to them.

*Live editing in five kinds.* In a doc, deck, design, sheet or whiteboard, people with edit access can work simultaneously and watch each other's changes appear as they happen. Claude Docs, Slides and Design are on every plan, including Free. Claude Sheets and Claude Whiteboards are in beta on paid plans.

*Claude stays involved.* Sharing does not end Claude's part in the work. It keeps working on the artifact whenever the creator, or a teammate with edit access, asks for a change.

*Comments carry targeted requests.* To have Claude change one part of an artifact, a person clicks Comment, clicks the spot in question, writes the request and leaves Send to Claude checked. In a doc the steps differ: the person selects the text, adds a comment and mentions @Claude. A request such as "shorten this paragraph" is then attached to the text it concerns.